Writing a trade-press article on how Japanese companies pick language models, a reporter wants to name the specific model version that came out ahead when one large consultancy ran its own comparisons.

For Nomura Research Institute (NRI), the version was Claude 3.5 Sonnet. Anthropic's case study on NRI lists "Top performance in internal benchmarks using Claude 3.5 Sonnet" among its key results. These were NRI's own internal benchmarks. The firm, a Japanese consulting and IT solutions company, develops custom tests based on real Japanese business operations instead of using standard industry benchmarks. The reporter can accurately write that Claude 3.5 Sonnet achieved top performance in NRI's internal benchmarks, attributing the claim to Anthropic's case study. Describing it as a win on a public benchmark would misstate the result.